An inventory tool's developer copied field definitions straight from his team's OpenAPI description into the schema he sends to Claude Sonnet 4.6. Several fields carry `nullable`, and requests go through without complaint, so he is inclined to leave them alone.

The requests use structured outputs on the Claude API, which constrain Claude's output to a JSON schema. `nullable` belongs to OpenAPI and isn't a JSON Schema keyword. Claude Mythos Preview and models with a version number of 5.5 or lower accept most such nonstandard keywords, which is why Claude Sonnet 4.6 lets it pass. Later models return an error, so the keywords shouldn't be relied on.

He can remove them now and express a possibly missing value with a type array:

```json
{ "type": ["string", "null"] }
```

On Claude Sonnet 4.6, each such parameter counts toward the limit of 16 union-type parameters across all strict schemas in a request.